To keep Claude informed about open tabs without spending a `list_tabs` call, an application running the Claude API's browser use tool (`browser_toolset_20260801`) returns two things in one result: some text, and a `browser_state` block listing its tabs. The API then leaves a blank line after the text and adds an `- Executed on tab_id: ...` line and an `- Available tabs:` list under a heading. Unlike `list_tabs` output, that list does not tag the active tab with `(current)`. This rendered addition is called the `Tab Context` footer.